A landscaper who has Claude draft her emails to new commercial clients worries that they will read like the automated pitches she deletes every morning. Anthropic's small-business plugin, in the GitHub repository anthropics/knowledge-work-plugins, addresses this in its outreach-composer skill. The skill includes a reference file, `reference/slop_test.md`, titled the Slop Test, which tells Claude to run every outreach draft through the test before showing it to the business owner.

The file lists the specific patterns that make copy read as machine-written: banned openers, banned filler phrases, structural tells, a rule for the ask and word ceilings. Its stated reason is that owners recognize all of these patterns instantly, because their own inboxes are full of them. Under those instructions, the test runs before the landscaper sees a draft.